Subtitle checks for a film festival were marked complete whenever the agent paused, including the evening it gave up on an error. In Claude Managed Agents (beta), a `session.status_idle` event means finished only when two things hold together: no dynamic workflow run (a job the agent starts for many-piece work) is open, and the stop reason is `end_turn`. In Python, with `open_runs` holding the IDs of runs not yet ended:

```python
match event.type:
    case "session.status_idle":
        if not open_runs and event.stop_reason.type == "end_turn":
            break
        # Any other idle: still waiting. Handle budget_reached and retries_exhausted here.
```

Every other idle falls through, and the developer writes its handling in that branch. After `retries_exhausted`, wait for the next idle if the session goes `running` again by itself. Otherwise send a `user.message` or read each run's result. After `budget_reached`, a run that ended gets the agent's turn only once the budget is raised or removed.